A large change to an avatar photo can sometimes be split into smaller edits across video segments instead of being rendered as a new frame. Claude is told to weigh that option, and to ask whether a fresh frame is needed at all, whenever a change feels too big to edit and it is about to write a compose-style prompt. The instruction appears in the avatar reference of the QuickDesign skill (anthropics/claude-plugins-community).